**Halfway through a conversation I'd like to add a tool and fix a typo in turn one. Any risk to the thinking blocks I've stored?**

There is a risk. In the Claude Messages API, thinking blocks are the parts of a response that hold Claude's reasoning, and you send them back in later requests. Three kinds of edit can make the thinking blocks that come later invalid: changing the system prompt, changing the tools, and changing earlier messages. Your plan involves two of the three.

Not every edit invalidates them. The preserved thinking rules say which edits are safe, so check both changes against those rules before you apply them to a conversation that already contains thinking blocks.